With structured outputs, a Claude Platform request carries a JSON schema alongside the content, and Claude's response follows that schema. Classification is one use for it. A developer describes the fields a label should have, such as a category, tags and a sentiment, sends a piece of content such as customer feedback, and receives the classification as JSON. Because the reply matches the schema, application code can act on the category it contains.